Xweather API & Maps is a plugin listed in the Claude marketplace. Its coverage spans four Xweather products: the Xweather Weather API, Raster Maps, MapsGL and Webhooks. According to its listing, the work it handles across those products consists of Weather API request URLs, static map images and tile URLs, the MapsGL SDKs, and push data delivery.